A volunteer contributor has edited the chat interface of the computer use demo in Anthropic's claude-quickstarts GitHub repository. Her unit tests, linter and type checker all pass, and she wonders whether that is enough to say the change works.

The demo's `verify` skill, at `computer-use-demo/.claude/skills/verify/SKILL.md`, says it is not. A skill here is an instruction file that tells Claude how to do a job, and this one covers checking changes end-to-end. It treats `pytest`, `ruff` and `pyright` as "CI's job, not evidence."

The surface that matters is the Streamlit web app running inside the container. The procedure has three steps: build the Docker image from the `computer-use-demo` directory, run it, and drive the Streamlit UI headlessly, with no visible browser window, using the Playwright browser automation library.